While tidying an internal tool that lists his company's Claude add-ons, Kwame finds a beta header in the request code. He would like to delete it, but he is unsure what the request needs once it is gone.

The tool calls the List Plugins endpoint of the Claude API, `GET /v1/organizations/plugins`. This endpoint accepts the header `anthropic-beta: ce-plugins-2026-09-01` but does not require it, so Kwame may keep or remove it. One rule applies if he removes it: a request without that beta header must send `anthropic-version`.

```bash
curl https://api.anthropic.com/v1/organizations/plugins \
    -H 'anthropic-version: 2026-10-21' \
    -H "Authorization: Bearer $ANTHROPIC_API_KEY"
```

This request carries no beta header and satisfies the rule. The Plugins API is for Claude Enterprise organizations only, not Claude Platform (Claude Console) organizations or organizations with HIPAA readiness enabled.